**Q: Is there a shortened "join" procedure for Helm, or can I rerun things from the directory I used for our first cluster? This is for an existing Claude Enterprise MCP tunnel.**

Use a new directory and go through the regular Helm setup in full, from start to end. The Helm setup marks every step that differs when the install is another one for an existing tunnel, so follow those marked variations as you reach them.

Two things come before that. Meet the Helm prerequisites for the new cluster, including its IP allowlist entry and outbound connections. Then choose `gateway.replicaCount` (default 2) for each cluster so that all installs total at most three tunnel clients, and apply the change in any existing cluster whose count changes. Use the chosen count during the setup.